**Q: Does the slash at the end of `path_prefix` actually matter when listing agent memories?**

It's required. When you list the memories in a Claude Managed Agents memory store (beta), `path_prefix` must end with `/`, and it scopes the results to one directory. Matching works on whole path segments rather than on leading characters. With `/notes/`, you get `/notes/todo.md`, while `/notes-archive/todo.md` is left out even though its path begins with the same letters.

In Python:

```python
page = client.beta.memory_stores.memories.list(
    store.id,
    path_prefix="/notes/",
)
```

To see a similarly named sibling directory, make another call with its own prefix, such as `/notes-archive/`, or list from `/`.